**`tool_result` blocks in the quiet-agent example**

A `tool_result` block answers one `tool_use` block from Claude. In Anthropic's Python quiet-agent example (a beta pattern on the Claude API) it has `tool_use_id`, copied from the call's `id`, plus `content` and `is_error`. The `read_file` tool looks paths up in `FILES`, a dictionary mapping paths to file text. An unknown path produces "File not found: {path}" with `is_error` true. One `"role": "user"` message returns all of a step's results.

```python
path = str(block.input.get("path"))
results.append(
    {
        "type": "tool_result",
        "tool_use_id": block.id,
        "content": FILES.get(path, f"File not found: {path}"),
        "is_error": path not in FILES,
    }
)
# after every block is handled:
messages.append({"role": "user", "content": results})
```